A warehouse company has an agent that drafts restocking plans. One morning a job is picked up by the company's server and then nothing happens: no plan, no error, only a session that appears to be waiting.

The agent runs on Claude Managed Agents (beta) in a self-hosted environment, where a worker on the company's machines claims work items from Anthropic's queue and executes the tools. The session has a memory store attached, which the SDK's `EnvironmentWorker` has to mount under `/mnt/memory` when it claims the work. If that mount is impossible at claim time, the worker fails the work item. The session emits no error event. It sits in the `idle` state with the stop reason `requires_action`.

Alerting that watches only for error events misses this case. An `idle` session with `requires_action` shortly after a claim points to the worker's log, where the mount failure is recorded.